**Choosing the right place for gateway sign-in settings**

An administrator turning on company-account sign-in to an LLM gateway (Claude Code v2.1.347 or later) deploys the settings in a single location, either a managed settings file or a device-wide MDM policy. Organizations with a policy helper put them in whichever file or MDM policy names that helper. On machines that already have a device-wide MDM policy for Claude Code, placing them anywhere else won't work, since that policy is then the only place from which Claude Code takes `inferenceIdpOidc`.